**Full rewrite or one extra rule?**

A team running `claude-opus-5-5` on the Claude API wants to alter a long, compacted conversation without invalidating retained thinking blocks. For one extra rule or a different set of available tools, they can add the change at the end of `messages` and leave the top-level parameters alone. For an actual edit to those parameters, the order matters: summarize everything first, retaining zero turns, and send the new values on the following call. The parameters in question are `system` and `tools`, and the summarizing step is compaction (beta header `compact-2026-09-04`).